Query parameters such as `?token=` and `?apiKey=` are never an acceptable place for a remote MCP server used in Claude to read a credential. URLs end up in server logs, proxies, and browser history, so a token placed in one ends up there too. The MCP authorization specification also prohibits access tokens in the query string. A server that uses a static credential should read it from a request header such as `authorization`.